**Q: What's `capability_access_all_ga`, and how is it different from `capability_access_all`?**

Both are blanket capability-access modes that appear as the `action` of an `organization` permission in the Claude API's List RBAC Role Permissions response (`GET /v1/organizations/rbac_roles/{rbac_role_id}/permissions`, Claude Enterprise organizations only).

`capability_access_all` grants every product-feature entitlement except `inference_hooks_inspection`, which a role holds only through its own row. `capability_access_all_ga` is narrower: it grants the subset of those entitlements that are for stable features. That subset is taken as it stands at permission-check time, so it is not a list frozen when the role received the grant.

The two modes share a limit. Neither `capability_access_all_ga` nor `capability_access_all` grants model-access entitlements.